Anthropic's Prior Authorization Review Skill, a Claude Code skill in the anthropics/healthcare GitHub repository for payer review of prior authorization requests, pairs its list of mistakes with four practices marked "DO". Claude is told to provide clear, actionable error messages, to give users options when things go wrong, to validate data quality at each step, and to execute MCP calls in parallel where possible. The MCP calls are queries to the skill's three healthcare connectors: NPI, ICD-10 and CMS Coverage.